**Q: Which secrets would let an agent approve its own pending call? Making a list of what to keep out of the sandbox.**

For Claude Managed Agents with async tools, the beta feature in which the agent calls tools from scripts, two kinds belong on the list:

* A Developer API key or a Claude API access token.
* A self-hosted worker's AWS or Google Cloud credentials.

If a script's calls can use either kind, the script can confirm its own call. The general rule is that a script can act with any credential that its calls can use. So don't give the agent a Developer API key or a Claude API access token, and on a self-hosted worker, run tool calls where they can't reach the cloud credentials or the cloud metadata server.